SEP-1024 (created 2025-07-22, Final) makes a consent dialog mandatory for Model Context Protocol (MCP) clients that support one-click local server configuration, and it recommends sandboxing and signatures as additional security layers. The dialog is a MUST-level requirement, while the extra layers are a recommendation. They are suggested because consent alone leaves residual risks: users may approve malicious commands despite warnings, and advanced attackers may obfuscate commands so that they appear legitimate. The current MCP specification, not this historical record, holds the authoritative requirements.